Farah manages a design studio and had Claude build a weekly priorities page as an artifact, a page that opens beside the conversation. She now wants two fixes. The whole list should be organized differently, and one heading near the bottom is worded badly. She has been struggling to explain in chat which heading she means.

Claude offers a route for each size of change. For a change to the whole artifact, she asks in the conversation, for example "Group the priorities by owner instead of by day."

For a change to one part, she points at it. She clicks Comment, clicks the spot on the page, writes her request and keeps Send to Claude checked. For the heading, that means clicking on the heading itself and writing the wording she wants there.